Java developers who access Claude through Microsoft Foundry add one platform artifact to the base Anthropic Java SDK dependency. In Gradle the two lines carry matching versions:

```kotlin
implementation("com.anthropic:anthropic-java:3.27.0")
implementation("com.anthropic:anthropic-java-foundry:3.27.0")
```

The `.backend()` method on `AnthropicOkHttpClient.builder()` then takes the platform-specific backend. For Microsoft Foundry, that backend is created with `FoundryBackend.builder()` or `FoundryBackend.fromEnv()`.